Three unlabeled identifiers arrived in a chat message from a colleague, and the developer of a ferry-timetable assistant on ECS has to place each in the right field of the Claude access configuration.

The prefixes sort them out. A federation rule in Workload Identity Federation maps a workload's identity token, such as one from AWS STS, to an Anthropic service account, and it refers to three other resources by ID:

- `issuer_id` takes the federation issuer's ID, which starts with `fdis_`.
- `target.service_account_id` takes the service account's ID, which starts with `svac_`.
- `workspace_id` takes the workspace's ID, which starts with `wrkspc_`.

In the rule's JSON, those fields appear like this:

```json
"issuer_id": "fdis_...",
"target": { "type": "service_account", "service_account_id": "svac_..." },
"workspace_id": "wrkspc_..."
```

The service account ID is nested inside `target`, while the issuer and workspace IDs are top-level fields of the rule.